Not every error from a Messages call in Go originates at the Claude API. A non-streaming request can be refused by the Anthropic Go SDK itself and never sent. This happens when the SDK's estimate of how long the request could take is over 10 minutes, and the input to that estimate is the request's `MaxTokens` value. The refusal is recognizable by its text: `streaming is required for operations that may take longer than 10 minutes`.